**Q: I need QC metrics and plots inside a bigger pipeline, with no filtering yet. Can single-cell-rna-qc be used piecemeal?**

Yes, through its modular approach. The single-cell-rna-qc skill in Anthropic's Bio-Research plugin provides `qc_core.py` and `qc_plotting.py` for custom workflows: skipping or reordering steps, different thresholds for subsets, conditional logic such as filtering neurons differently from other cells, partial execution such as metrics and plots without filtering, integration into a larger pipeline, or criteria the command-line parameters don't support. Run from the `scripts/` directory or add `scripts/` to `sys.path` to import them:

```python
import anndata as ad
from qc_core import calculate_qc_metrics, detect_outliers_mad, filter_cells
from qc_plotting import plot_qc_distributions  # Only if visualization needed

adata = ad.read_h5ad('input.h5ad')
calculate_qc_metrics(adata, inplace=True)
```